Why does a field copied straight from a sample not match what the editor's type checker expects? A junior developer on a tutoring app asks this after pasting example code for a video session and seeing the participant's name property spelled differently in two places.

The React Native Video SDK troubleshooting notes in the partner-built Zoom plugin (anthropics/knowledge-work-plugins repository) describe this naming inconsistency. According to those notes, some samples and docs use `username`, all lowercase, while current typed wrappers often use `userName`, with a capital N. The word "often" matters: the notes don't declare one spelling correct everywhere. Their recommended fix is to normalize to the exact type definitions of the wrapper version that is installed. The developer should open those definitions, see which spelling they declare, and use it consistently throughout the app.